**Some people on my team would rather click around than write scripts. If we host Claude Managed Agents ourselves, are we stuck with only the API and a CLI?**

Your teammates get a web interface too. A self-hosted Claude Managed Agents server provides a console, which is a webpage served at the server's own address. People sign in to it through your identity provider, and from there they can create agents and run sessions.

The console sits alongside the programmatic routes. Your own code and scripts reach the same server with the SDK or the `ant` CLI, while environments and their environment keys are created with the admin CLI, `cma-server-admin`.